**Reviewing calendars and pipelines in MakeBox CRM**

For a review of calendars and appointments, or of sales opportunities and pipelines, in MakeBox CRM (customer relationship management), the Claude marketplace plugin AI CRM by MakeBox includes one component covering all four. The condition given is that the location be authorized. Its name reflects both the scheduling side and the selling side: `makebox-crm-calendar-sales`.